# How to add an optional look-back window to an email-agent action

These steps apply to TypeScript action templates in the email-agent demo of the anthropics/claude-agent-sdk-demos repository. A template's `config.parameterSchema` is a JSON schema for its parameters, and its `handler` receives them as `params`.

**1. Declare the parameter with a `default` and leave `required` empty.** The CEO weekly summary template does it this way:

```typescript
parameterSchema: {
  type: "object",
  properties: {
    weeksBack: {
      type: "number",
      description: "Number of weeks to look back (default: 4)",
      default: 4
    }
  },
  required: []
}
```

**2. State the same default again in the handler.**

```typescript
const { weeksBack = 4 } = params;
```

The template `label_urgent_customer_support` ("Label Urgent Customer Support Emails", in `agent/custom_scripts/actions/label-urgent-customer-support.ts`), which flags support mail with urgent keywords or VIP senders, follows the same pattern with `hoursBack` and the value 24.

**3. Convert the value to days and build a Gmail-style query.** Weeks are multiplied by seven, while hours are divided by 24 and rounded up.

```typescript
// CEO summary
const query = `from:sarah.chen@company.com subject:"Weekly Update" newer_than:${weeksBack * 7}d`;
```

```typescript
// Urgent support
const query = `to:support@company.com newer_than:${Math.ceil(hoursBack / 24)}d`;
```

The CEO address in the first query is an assumed example written directly into the code, so replace it with the real sender.

**4. Run the search.**

```typescript
const emails = await context.emailAPI.searchWithGmailQuery(query);
```

**5. Check the effect of rounding.** Because of `Math.ceil`, an `hoursBack` of 6 produces `newer_than:1d`, a whole day of mail, and 30 produces `newer_than:2d`. The weeks conversion has no such gap: 4 weeks becomes `newer_than:28d`.